**Why tool changes are added by hand to Fusion cycle times**

Tool-change time is missing from the per-operation cycle times that Fusion returns, even when a tool-change time has been supplied to the call. Anyone totalling machining time has to add tool changes separately. That warning comes from the CAD adapter reference in the Claude for Manufacturing plugin, and the call it concerns is `getMachiningTime`, one of the CAM operations behind the plugin's `quote-build` skill.